Asking `claude-sonnet-5-6` about release blockers with a remote Model Context Protocol (MCP) server attached takes three extra arguments in Python: a server list, a toolset and a beta value. A toolset limited to two keys leaves every server tool enabled at its defaults.

```python
client = anthropic.Anthropic()

response = client.beta.messages.create(
    model="claude-sonnet-5-6",
    max_tokens=1000,
    messages=[{"role": "user", "content": "What's blocking the release?"}],
    mcp_servers=[
        {
            "type": "url",
            "url": "https://example-server.modelcontextprotocol.io/sse",
            "name": "example-mcp",
        }
    ],
    tools=[{"type": "mcp_toolset", "mcp_server_name": "example-mcp"}],
    betas=["mcp-client-2025-11-20"],
)
```

Those arguments, `mcp_servers`, `tools` and `betas`, invoke the beta MCP connector through the Python SDK method `client.beta.messages.create`.